**Admin API keys** became the name of the tenant portal's **Compliance API keys** page in Claude for Government release 2026.12.16.1. The rename applied where tenant usage keys, the beta keys that read usage and estimated cost through the Analytics API, are available. On that page, administrators began choosing what each new key can read.